`processedEvents` is the `Set` that the Zoom plugin's retry-deduplication example uses to remember which Zoom webhook events have been handled, so that retried deliveries are skipped. Its entries are temporary. After an event is processed, a `setTimeout` call deletes that event's ID once 2 hours have passed, a delay written as `2 * 60 * 60 * 1000` milliseconds. The example is in the anthropics/knowledge-work-plugins repository.

```javascript
  // Clean up old entries after 2 hours
  setTimeout(() => processedEvents.delete(eventId), 2 * 60 * 60 * 1000);
```